**Q: I came across a page on claude.com called "Problem Solvers." What is it, and which companies are on it?**

A: It is Anthropic's page, at claude.com/problem-solvers, of unscripted conversations between founders who build on Claude and the Anthropic engineers deeply embedded in their work. Leaders of six companies appear. Michael Truell represents Cursor, Max Junestrand represents Legora, Anton Osika represents Lovable and Scott Wu represents Cognition, each as co-founder and CEO. Michele Catasta speaks for Replit as its President & Head of AI, and Kay Zhu speaks for Genspark as co-founder and CTO. Anthropic's framing is that what keeps these founders building on Claude is "a partnership that scales with their ambitions."